**We already keep a state-by-state coverage memo. I'm guessing the employment-legal setup can read that so I don't have to recite every state from memory?**

Correct. Ahead of the footprint questions, the cold-start interview in the employment-legal plugin (Anthropic's claude-for-legal repository) asks whether you have a jurisdiction table, a state-by-state coverage memo, or a list of active employee locations from your HRIS. You can paste the contents or share a file path, and Claude extracts the footprint, the map of jurisdictions where you have employees. Saying "no" leads to questions one at a time. That footprint feeds /wage-hour-qa, /worker-classification, /hiring-review, /termination-review and /policy-drafting, because every wage-hour question, worker-classification check and handbook supplement branches on jurisdiction.